**A pointer at (2000, 1000) is reported as [1000, 500]**

On a 2560x1440 display captured in 1280x720 screenshots, the `cursor_position` tool should report half of each real value. A TypeScript driver for the beta computer toolset gets there by multiplying by the screenshot dimension, dividing by the display dimension and rounding down, which is the job of your `toScreenshot()` helper. Points traveling inward pass through `toDisplay()` instead, where an out-of-bounds one triggers a `ToolError` from `@anthropic-ai/sdk/helpers/beta/toolsets`. Both size constants are yours to define.

```typescript
// inside toScreenshot(x, y)
return [
  Math.floor((x * SCREENSHOT_SIZE.width) / DISPLAY_SIZE.width),
  Math.floor((y * SCREENSHOT_SIZE.height) / DISPLAY_SIZE.height)
];
```